Arjun has finished a long conversation with Claude about a company's results. Now he has his spreadsheet open and keeps scrolling up through the chat to find which cells were mentioned and why.

There is a tighter way to move from Claude Cowork to Claude for Excel. Before ending the Cowork session, Arjun asks for a one-paragraph brief that includes the cell references. Then, with the Claude for Excel add-in installed and the workbook open, he pastes that brief into the sidebar. It might read:

```
Q4 print: rev $2.72B (beat), GM 45.7% vs my 42.4%.

Flag on Assumptions!C7 — FY28E GM at 43.0%, mgmt didn't guide past FY27. Walk me through C7, then build best/base/worst scenarios on the margin range.
```

Here "print" means the earnings report and "GM" means gross margin. The pasted text gives Claude for Excel the results and the flagged cell to start from.